**Q: My AI agent decides at runtime which Zoom tool to call. I figure MCP fits better than writing raw REST calls first. Am I right?**

Yes. The partner-built Zoom plugin for Claude, in anthropics/knowledge-work-plugins, handles this choice in its `zoom-general` routing skill. When an AI agent chooses tools dynamically, or when you need cross-platform AI tool interoperability, the skill routes to `zoom-mcp`, the skill for AI-driven tool workflows over Zoom data. Its reasoning is that MCP is optimized for dynamic tool discovery and agentic workflows. It also carries a matching guardrail: do not force raw REST-first routing when the task is AI-agent tool orchestration.